I get pulled into meetings constantly. Can I stop halfway through the employment-legal plugin's setup and come back without starting from scratch?

You can. In the cold-start interview of the employment-legal plugin from anthropics/claude-for-legal, saying "pause", "stop" or "let me come back to this" saves your progress, and Claude is told to mention this option up front. To continue later, run the same command again:

```
/employment-legal:cold-start-interview
```

When setup finds a paused configuration, the skill has Claude welcome you back, name the section where you paused, confirm that your earlier answers are saved, and ask whether to pick up where you left off or start over. Questions you already answered are not to be asked again.